**Q: I must rename an MCP server for Claude Sonnet 5.6, but users have conversations open that already called it. How do I keep those alive?**

Change the name in `mcp_servers` and in `tools`, then rewrite `server_name` in every `mcp_tool_use` block that you send back. That rewrite edits earlier turns, so until the conversation ends, send the `thinking-binding-controls-2026-08-01` beta header and set `prefix_mismatch_behavior` to `"drop_block"`:

```json
{
  "model": "claude-sonnet-5-6",
  "max_tokens": 16000,
  "thinking": {
    "type": "adaptive",
    "block_binding": { "prefix_mismatch_behavior": "drop_block" }
  },
  "messages": [{ "role": "user", "content": "..." }]
}
```

The API then drops the failing thinking blocks and reports them in the response's top-level `input_transformations` array. This is a stopgap, because dropped blocks can increase output tokens.